With ten minutes left before a client call, freelance web developer Daniel has just finished the "Plugins" lesson in Claude Academy's "Claude Code in action" course. He is unsure whether more tests lie ahead and whether he has time to wrap up now.

He does have time. The course ends with a single course quiz, labeled "Quiz 1 of 1" and listed at 3 minutes. It comes directly after "Plugins", which appears as the previous lesson on the quiz page. The item shown as up next after the quiz is the completion badge.

Daniel's remaining steps are therefore short. He opens "Course quiz" in the "Claude Code in action" outline, sets aside the listed 3 minutes, and then continues to "Completion badge", the last entry in the course.